**Last week's timing is not a baseline**

A figure recorded days ago and a figure recorded today can differ simply because Claude API traffic load and time of day differ. To keep that variation out of the result, the unchanged setup is timed again beside the changed one: identical tasks, alternating between versions, a client that experiences what production does, and a prompt cache already warmed. This is comparing within one run, with the two versions interleaved.